Ticket sales are up at an event-venue platform, and so are its Claude Opus 5 bill and response times. Seating FAQs, artist-bio rewrites and an agent that refactors the checkout code all run with identical settings.

Claude Opus 5 supports all five levels of effort, the Messages API parameter `output_config.effort`, and defaults to `high`. The two levels below the default, `low` and `medium`, are the primary control for token cost and response time. They can be used liberally, on the condition that evals show quality holds, so the FAQs and bios are the first candidates to test.

The levels above the default serve different work. `xhigh` fits demanding coding and agentic tasks such as the checkout refactor, and `max` fits a task that justifies unconstrained token spending. At either one, Opus 5 needs a large `max_tokens`.